Before demonstrating a research agent to colleagues, an operations engineer named Farid wants to confirm that the service on his laptop is up, without sending it a real question. He launched the claude-cookbooks local Docker research agent from Anthropic in hybrid mode, which runs a FastAPI server through `docker compose up --build`.

That server listens on port 8000 and has a health endpoint. From another shell, Farid runs:

```bash
curl http://localhost:8000/health
```

According to the interface contract shared by the Docker, Modal and Kubernetes tiers, `GET /health` returns status 200 with `{"status": "ok"}` and serves as a liveness check for orchestration. Seeing that reply, Farid knows the server is alive. The same port, 8000, also receives conversation messages at `/sessions/{session_id}/messages`.